A school-lunch ordering service posts a chat alert whenever its weekly menu-planning agent fails to launch. The handler receives a webhook notification, then pages through the job's entire history and guesses that the newest entry is the right one.

There is a direct lookup. In Claude Managed Agents (beta header `managed-agents-2026-04-01`), each trigger of a scheduled deployment writes a deployment run record, and a `deployment_run.*` webhook event carries that record's ID as `data.deployment_run_id`. The handler reads the value into `run_id` and fetches that one run with the Python SDK:

```python
run = client.beta.deployment_runs.retrieve(run_id)
print(run.session_id or run.error.type)
```

The raw HTTP form is `GET /v1/deployment_runs/{deployment_run_id}`. A successful run yields its `session_id`, and a failed run yields an `error` for the alert text. These webhook events come from scheduled runs only; manual runs do not emit them.